Playground in the Claude Console had two stated limitations when Anthropic announced its rename from Workbench: it did not save prompt history, and it did not evaluate prompts. Anthropic's changelog entry worded this as "Playground doesn't currently save prompt history or evaluate prompts," so the limitation describes the tool as of that announcement.